Claude Opus 5.5 with effort raised to `xhigh` matched the frontier model on a set of coding problems for less money. The set was 463 of the 478 problems in Anthropic's SWE-bench Pro subset, those whose reference solutions also pass with no network access. Opus 5.5 at `xhigh` solved 96.5% for $0.75 USD per solved task. Claude Fable 5.2 at `high`, its default on the Messages API, solved 96.3% for $1.39 USD. Opus 5.5 was level with it for a little over half the cost.